**Q: I'm new to this. `/eval-builder` showed bugs that `/code-review` missed, but my repo has no `REVIEW.md`. Where do I put a rule so I can try it before merging?**

Create `REVIEW.md` at your repository root and add the rule there. That file holds the rules that customize code review. If you aren't sure what to write, ask Claude to suggest a rule. Then run the eval again to see whether the rule helped, all before you merge anything.

For a fair comparison, first grow the test set to at least 20 bug-introducing pull requests and as many healthy ones. Each run counts toward your usage. `/eval-builder` is in public beta in Claude Code v2.1.346 or later and needs a Claude subscription rather than an API key.